Marcus runs an internal assistant for a logistics firm, and its menus of tools, prompt templates and readable resources go stale whenever the Model Context Protocol (MCP) server adds something. His workaround is a timer that refetches all three lists. MCP version 2026-07-28 lets the client ask to be told instead, through a `subscriptions/listen` request whose `notifications` field is a `SubscriptionFilter`.

Each boolean in the filter maps to one notification. Setting `toolsListChanged` to true brings `notifications/tools/list_changed`. Setting `promptsListChanged` to true brings `notifications/prompts/list_changed`. Setting `resourcesListChanged` to true brings `notifications/resources/list_changed`. To cover all three menus, Marcus sends:

```json
"notifications": {
  "toolsListChanged": true,
  "promptsListChanged": true,
  "resourcesListChanged": true
}
```

If he leaves one of these out, the server MUST NOT send that notification type on the stream.